A tutor creates a brand-new Claude organization, connects it to a language-practice app, and starts a lesson. The app's developer expected an out-of-credit error but logs `403 user_profile_not_billable`.

The app uses linked billing, which is in beta under Claude Platform OAuth and charges Claude API requests to the customer's organization. A new organization can link before its billing is set up, and the two situations return different errors:

| Customer's state | Error |
| --- | --- |
| Billing not set up yet | `403 user_profile_not_billable` |
| Billing set up, no credit | `402 linked_organization_spend_limit_reached` |

The developer asks the tutor to buy credits on the Billing page at https://platform.claude.com/spending/billing, then sends the request again. A purchase can take some time to apply, so if either error still appears, the app tries again later.